**How do I find which workspaces a Claude Platform user profile is attached to?**

List your workspaces with the Admin API, which needs admin access, and look for the profile's `uprof_` ID in each workspace's `user_profile_id` field. Read every page of the list, since a match can sit on any of them.

On Claude Platform on AWS, repeat the listing in each AWS account and region that you use.

You need the complete set when deleting a user profile: the API refuses the delete with a `400` while the profile is attached to a workspace, so every workspace that has it attached must be archived first.